**Allowing a tool from an MCP server**

When a workflow loads an MCP server and also lists the tools that Claude Code may use, the two settings travel together in the `claude_args` input of the Claude Code Base Action (`anthropics/claude-code-base-action@beta`). `--mcp-config` supplies the server configuration and `--allowedTools` names the permitted tools. An MCP tool joins entries such as `Bash(git:*)` and `Read` under an identifier built from the prefix `mcp`, the server's name and the tool's name, which gives the pattern `mcp__<server-name>__<tool>`.

```yaml
claude_args: |
  --mcp-config "mcp-config.json"
  --allowedTools "Bash(git:*),Read,mcp__server-name__custom_tool"
```